**Q: What do I need before I can use Invezgo with Claude? Any account will do, I guess?**

Not just any account. The Invezgo connector, which gives Claude access to Indonesian stock market data from the Indonesia Stock Exchange (IDX), requires an Invezgo account with an active plan in one of four tiers: ADVANCE, PRIME, MAX or ELITE. The plan has to be active, so a lapsed one doesn't meet the requirement. As for logging in, the Claude marketplace listing says that you sign in with OAuth, an authorization standard for connecting one service to another.